Only the first line of a three-point brief reached the agent. The developer of a greeting-card verse generator had typed "Tone: playful", pressed Enter to start the next point, and watched the fragment go out as a complete message.

This is how the terminal view of `ant beta:sessions connect <session-id>` works. The beta `ant` CLI command attaches to a Claude Managed Agents session, and in its input line plain Enter submits the text as a `user.message` event.

A newline takes a different key: Alt+Enter or Ctrl+J. For her brief, the sequence is:

1. Type `Tone: playful`, then press Alt+Enter.
2. Type `Length: four lines`, then press Ctrl+J (either key works).
3. Type `Occasion: retirement`, then press Enter.

The three lines now travel together in one `user.message`.